Setting `ref` to a full commit SHA pins a Claude Code `github` or `git` marketplace source, the object that says where a plugin marketplace is fetched from. Refreshes and auto-updates then leave the marketplace on the commit you reviewed.

```json
{ "source": "github", "repo": "acme-corp/plugins", "ref": "a1b2c3d4e5f6a7b8c9d0e1f2a3b4c5d6e7f8a9b0" }
```

Before you pin, update Claude Code on every machine. Versions earlier than v2.1.324 can't load a marketplace whose `ref` is a SHA.